For someone who wants Claude to draw on the people, projects and conversations they have recorded on their own computer, the Claude marketplace lists a connector that gives Claude access to a personal journal. That connector belongs to solstone, a personal journal platform whose code is open source. Its listing is found at claude.com/marketplace/plugins/solstone.